**Q: I'm writing an on-call runbook for our Claude integration and got stuck on the "request declined" page. Is there official guidance on what to do, or do we invent our own?**

Official guidance exists, and it is organized by category. Claude Platform classifies refusals, which are requests a model declined, with a refusal category. For each value of that category, Anthropic's refusal categories reference explains what the value covers and how to handle it.

That structure suits a runbook well. Give each category value its own entry, summarize what it covers, and base the response steps on the handling documented for that value. The engineer on call then starts from the category on the refusal and follows the matching entry.